Whether a Claude model supports on-demand compaction and whether its thinking stays valid in the kept turns after compaction are separate questions. The Models API answers only the first. A harness that depends on preserved thinking cannot infer the second from a positive answer to the first. The field that gives this limited answer is `capabilities.compaction`, read with the beta header `compact-2026-09-04`.